**Lesson 38, "Run it twice"**

"Run it twice" is lesson 38 of AI Fluency for Scientists (beta), a Claude Academy course, and takes 3 minutes. It has learners run their personal benchmark two times to see how much the result varies when nothing has changed. The lesson's reasoning is that Claude doesn't give exactly the same answer twice, which makes one benchmark run like a single measurement that needs a replicate.